# Troubleshooting `quickdesign meta` Commands

This list covers problems with Deploy Meta, the `quickdesign meta …` command group of the QuickDesign CLI, following the guidance in the QuickDesign skill.

**A command prints `No valid Meta access token found`.** All `quickdesign meta` subcommands depend on a Meta (Facebook) account being connected to QuickDesign. The terminal cannot make that connection, because it is an app-side OAuth with no CLI flow. Go to app.quickdesign.io/deploy-meta, finish the "Connect Meta" step, then retry.

**A design id is rejected with a 403.** `quickdesign meta publish` accepts only designs that belong to the logged-in user, and it rejects ids belonging to others.

**A video design has to have a thumbnail.** Video designs do need one, but the QuickDesign backend resolves it automatically from the design row.

**A sales campaign was published without a pixel.** With the `OUTCOME_SALES` objective, omitting `--pixel` does not stop the publish. The skill's Deploy Meta reference says the omission cripples optimization and advises recommending a pixel. The account's pixels can be looked up with this command:

```bash
quickdesign meta pixels --account act_X
```

**Report or radar figures seem out of date.** `quickdesign meta radar` grades creatives to show which ads to kill or scale, and its `--compute` flag re-syncs the data first.

```bash
quickdesign meta radar --account act_X --compute --human
```

Run it once, then re-read the results. A run lasts roughly 30–90 seconds and puts heavy load on the Meta API, which is why the skill says not to call it repeatedly in a loop.